Enrichr MCP Server, a Claude marketplace plugin made by Tianqi Tang for gene set enrichment analysis with the Enrichr API, has configurable output formats. Its listing names three of them: detailed, compact or minimal. The same listing states that the server can also export results to TSV files.